A research lab keeps its protocol notes in a local file and a copy in a memory store. Ingrid, who manages the lab's tooling, wants a quick way to tell whether the stored copy has fallen behind the local one.

The read-only `content_sha256` attribute of `anthropic_beta_bedrock_memory`, the Anthropic Terraform provider's resource for a text document in a memory store, gives her that check. It is the lowercase hex SHA-256 digest of the UTF-8 `content` bytes, 64 characters long. The server applies no normalization, so a client that hashes the same bytes gets the same value. Ingrid computes the SHA-256 of her local file's UTF-8 bytes and compares it with the attribute; a mismatch means the two differ. A locally computed hash can also serve as the value for a `content_sha256` precondition on an update.